**Tidying scattered files before an upload**

Tomás builds internal tools for a publishing house. The material for his copy-editing skill is spread around the repository: a style guide in one folder, a word list in another, and SKILL.md buried two levels down in a subfolder. He plans to collect the files from wherever they happen to sit and upload them as the skill's next revision.

The Claude API's beta Create Skill Version method (`POST /v1/skills/{skill_id}/versions`) sets two rules for whatever is sent in its `files[]` form-data parameter. First, all files must be in the same top-level directory. Second, the upload must include a SKILL.md file at the root of that directory.

Tomás's layout breaks both rules. He gathers the style guide and the word list under one directory, moves SKILL.md to the top of it, and then uploads the files.